**About to turn on streaming for a service that already uses `fallbacks`. Any traps?**

Two, both specific to server-side fallback, the Claude API beta that moves a classifier-refused request to another model.

The tool runner is the first. It works with `fallbacks` when you don't stream, but a stream can fail after a fallback. Staying non-streaming avoids that failure.

Structured outputs are the second. A refusal can arrive partway through a stream, after the first model has written part of its JSON. That unfinished JSON can sit ahead of the `fallback` block. Joining all the text together can give you something unparseable, so read the last `text` block and parse that one.